**Detecting that a stop hook already kept Claude going (Python Agent SDK)**

A callback for the `Stop` hook event in the Python Agent SDK can check whether Claude is already continuing because of a stop hook. In that situation the input carries `True` in a boolean that is never omitted, so it can be read by direct indexing. The key is `stop_hook_active`, and it is defined on `StopHookInput`, the input type for `Stop` events.

```python
def already_continuing(hook_input):
    return hook_input["stop_hook_active"]
```